**App Attest: models added on January 5, 2027**

App Attest apps gained access to more Claude models on January 5, 2027. From that date, apps using App Attest could call Claude Opus 5.6 as well as Claude Fable models. The change named two operating systems, iOS and macOS, and it appeared on Claude Platform under the title "Claude Opus 5.6 and Claude Fable with App Attest."